A table of token counts and seconds shows what each setting consumed, but it does not display the replies that Claude wrote. A developer tuning a product-description route, for example, would feed in requests that the route really receives and then read what comes back at every level. Both steps, using the app's own requests in place of the sample prompt and reading the answers, are part of Anthropic's guidance for comparing Claude API effort levels.